The prompt line "NEVER use ellipses" states a prohibition and gives the model no reason for it. A more effective version reads: "Your response will be read aloud by a text-to-speech engine, so never use ellipses since the text-to-speech engine will not know how to pronounce them." The rule is unchanged, but the reason now comes with it, and current Claude models, including Claude 4.6 and later models and Claude Haiku 4.5, can generalize from that reason. The rewrite is an instance of adding context to an instruction.